Who can read the data in an Enterprise Frontier Safeguards bucket, and what follows when Anthropic's writes to that bucket fail, both depend on the kind of data involved. Anthropic's Enterprise Frontier Safeguards, a beta feature, sorts the data into three categories named Sealed Safety Data, Transcripts, and Safety Correspondence. The arrangement that places these three categories in a bucket in your own cloud account is called customer-owned storage.